Before wiring anything into his web app, a data analyst named Tomás wants a few lines in a notebook that show exactly what comes back when Claude on Amazon Bedrock sends an answer in pieces. He already has a Bedrock `client`, a `model_id` and a helper called `add_user_message` that adds a user message to a list.

The shortest useful experiment uses `converse_stream`, the Bedrock function that streams text as it is generated. In Python, he passes `messages` and `modelId`, then iterates over `response["stream"]` and prints each item:

```python
messages = []
add_user_message(messages, "Write a 1 sentence description of a fake database")
response = client.converse_stream(messages=messages, modelId=model_id)

for event in response["stream"]:
    print(event)
```

This loop prints every event as it arrives, whatever its type, so Tomás sees the response come in chunks and can inspect the shape of each one.